**Worked example: sizing up Claude Startups benefits**

Suppose a founder wants to list what Claude Startups offers its members under the expansion that Anthropic announced on October 6, 2026. She works through three of the benefits and then checks whether her company can apply.

**Step 1: the API credit.** Members can get a $1,000 credit for the first-party Claude API through the Claude Console. Because the credit is one-time, she enters $1,000 once and does not repeat it in later months or years.

**Step 2: partner offers.** The Claude Startup Stack, which was new with the expansion, gives members access to partner discounts and credits of up to $45,000. She labels this line as a ceiling, since the words "up to" make $45,000 the most that is on offer. She also keeps it separate from the API credit, because these discounts and credits come from partners.

**Step 3: office hours.** Members can also get virtual office hours with Anthropic's Applied AI team. The changelog entry put no dollar figure on this benefit, so she lists it without an amount.

**Step 4: availability.** All of these benefits are for members, so admission comes first. On October 13, 2026, Anthropic said in an update that the current Claude Startups cohort was full and that it was not accepting new applications at that time. If her company had not applied before that update, she could not have submitted a new application as of October 13, 2026.